# Review of a draft Claude Academy study plan

A teammate submitted this plan for new developers:

> - "The Claude Code course", 1 hr
> - "The MCP course", 1 hr
> - "The cloud course", 8 hr, 8 quizzes

**Comment on line 1.** The name is ambiguous, since Claude Academy has two courses named for Claude Code. The 1 hr figure matches "Claude Code in action", a 9-lesson course under "Learn the products". "Claude Code 101" is the other one: 12 lessons, 1.5 hr, under "Start your journey". Both have 1 quiz and a completion badge. Name the one you mean, or budget 2.5 hr for the pair.

**Comment on line 2.** Spell out MCP as Model Context Protocol, and note that "Learn the products" has two courses on it. One hour fits "Introduction to Model Context Protocol", which has 10 lessons. "Model Context Protocol: Advanced topics" has 11 lessons and needs 1.5 hr. A quiz and a completion badge are listed for each.

**Comment on line 3.** Those numbers hold only for "Claude with Amazon Bedrock", which has 65 lessons, 8 quizzes and an 8 hr duration. "Claude on Google Cloud" has 66 lessons and 9 quizzes and takes 8.5 hr. Both are under "Build with the API" and offer completion badges.

**Suggested revision for a team on Google Cloud:**

> - Claude Code 101, 1.5 hr
> - Claude Code in action, 1 hr
> - Introduction to Model Context Protocol, 1 hr
> - Model Context Protocol: Advanced topics, 1.5 hr
> - Claude on Google Cloud, 8.5 hr
>
> Total: 13.5 hr